**Minimum SDK version for `app.registerTool`?**

My MCP App already renders fine in Claude, and I pinned the MCP Apps SDK a while back. Figured any version that renders the UI can also register tools from it. True?

**Answer:** Don't assume so. `app.registerTool` requires `@modelcontextprotocol/ext-apps` 1.7.0 or later, so check your pinned version and upgrade if it's older.

That function is the one you call in the view's script (a view being one rendered instance of your UI in Claude) to register an app tool, which lets Claude change what the app shows while a user has it open. Its input schema has a separate requirement: a library that implements Standard Schema with JSON Schema output, such as zod 4.2 or later. App tools themselves aren't available in every organization or conversation.